**Does Claude Tag only do something when a person pings it, or can it run by itself?**

It can do both. Claude Tag is Claude in Slack, and the basic way to invoke it is to mention `@Claude` in a message. You don't have to ask every time, though. Each Claude Tag use case, such as catching up on a channel, triaging requests or posting a status digest, can be set up to run on a schedule or to watch a channel. The feature to look for is routines: a routine turns any use case into a scheduled job. If you find yourself typing the same request to `@Claude` repeatedly, set it up as a routine instead.